**Q: Checking my understanding: if I attach a plugin to one of our @Claude identity profiles, it loads in all the sessions that profile covers, right?**

Yes. Plugins attached to an @Claude identity profile load in every session that the profile applies to. An identity profile is a named, reusable bundle of policy, and plugins are one of the things it can carry, as the `config-guide` skill of the `claude-tag-troubleshoot` plugin explains.

Which sessions a profile applies to depends on the scopes it is bound to: the organization, a workspace agent scope, or a channel agent scope. If a configured plugin doesn't load, the same plugin's `/debug-plugins` command diagnoses the cause from inside the running session.